A pantry-tracking app written in Swift suggests meals through Apple's Foundation Models framework. Its developer wants to try Claude there, and also has a prompt-comparison harness built on the OpenAI SDK.

For the app, the Apple Foundation Models package is the fit. It is a Swift package, a Messages API feature, that makes Claude available as a language model in Apple's Foundation Models framework.

For the harness, OpenAI SDK compatibility is a layer that lets code written with the OpenAI SDK call the Claude API. It is meant for testing and comparing models. Running the meal prompts through Claude side by side with other models matches that purpose, while the shipping app uses the Swift package.